Something changed between two releases of a surveying firm's site-notes add-on, and its author is on leave. A developer wants to compare what was actually uploaded each time instead of guessing from commit messages.

The plugin versions resource of the Plugins API, available to Claude Enterprise organizations, gives access to the stored files. Three `GET` endpoints cover the job:

```http
GET /v1/organizations/plugins/{plugin_id}/versions
GET /v1/organizations/plugins/{plugin_id}/versions/{version}
GET /v1/organizations/plugins/{plugin_id}/versions/{version}/content
```

The first lists the plugin's version history, where the developer finds the two releases. The second looks up a single version. The third, ending in `/content`, downloads that version's files, so calling it once per release yields two sets of files to compare locally.

An Enterprise Admin API key with the `read:plugins` scope is enough, since that scope covers every `GET` endpoint of this API, archive downloads included.